An open-source starter template for a chess-commentary bot has a README field that asks which web address the bot calls and which data handling statuses go with it. The maintainer has left it blank, because the Python code never spells out a path:

```python
import anthropic

message = anthropic.Anthropic().messages.create(
    model="claude-opus-5-6",
    max_tokens=1024,
    messages=[{"role": "user", "content": "Comment on the opening 1. e4 e5."}],
)
```

This call uses the Messages API, Claude Platform's direct model prompting interface. Its data handling terms name a single applicable endpoint, `/v1/messages`, so that path goes in the field. Two statuses belong beside it. The endpoint is eligible for zero data retention, with restrictions for the group of models Anthropic calls Covered Models, and it is eligible for HIPAA readiness. The maintainer shouldn't copy these statuses onto any other path, since the Messages API entry lists no other endpoint.